Memory stores in Claude Managed Agents (public beta) must never hold credentials, API keys or tokens. A memory store keeps text documents across sessions, and its memories come back verbatim into future contexts. A key written there a single time is therefore replayed into every later session that mounts the store. Secrets belong in a vault instead, as `environment_variable` credentials.